**Q: New to this. Our Claude Code self-hosted runners each handle one session and then quit. Sessions clearly finish, but Prometheus almost never shows anything completing. Why?**

You're running a one-shot environment, meaning `--capacity 1` with the default `--drain-grace-sec 0`. In that setup, each runner process exits moments after its single session ends.

The three end-of-session counters, `sessions_completed_total`, `sessions_failed_total` and `sessions_interrupted_total`, increment only when the session ends, right before that exit. A Prometheus scrape every 15 to 60 seconds rarely lands in the short gap before the runner's series disappears, so the increment usually goes unrecorded. The gauges `claude_code_self_hosted_runner_active_sessions` and `claude_code_self_hosted_runner_capacity` are valid at every scrape, and the `post-session` hook is the way to report a session's outcome. Claude Code self-hosted environments are in public beta on Team and Enterprise plans.